A Sign in with Claude app (beta) normally reads **In review** after submission unless Anthropic approves it at once, and a new name, logo, or homepage sends a live app back to review. One group of organizations skips both: publishing takes effect immediately, and later edits aren't reviewed. That group is the organizations on invoiced billing, meaning those that Anthropic invoices.